**I belong to a couple of organizations in the Claude Console. When I log in from the terminal, how does `ant` know which one I mean?**

You tell it during your first sign-in. Run this command with `ant`, the Claude Platform command-line tool:

```bash
ant auth login
```

It opens your browser, and the sign-in continues there. On the first occasion, you are asked to select an organization, since you belong to more than one, and after that you pick a workspace. Someone with a single organization skips the organization choice and selects only the workspace. From then on, the Anthropic SDK and the CLI use those credentials automatically, except when the `ANTHROPIC_API_KEY` environment variable is set.